**Q: Am I right that the HubSpot Sales plugin for Claude draws on a deal's history when it drafts a follow-up?**

You are right. The HubSpot Sales plugin drafts personalised follow-ups, and its listing in the Claude plugin marketplace describes them as "grounded in deal history." The plugin helps before a conversation too: you can prep for any call with full CRM context, where CRM (customer relationship management) refers to the information held in HubSpot. The listing names these two workflows follow-up drafting and call prep, and you run both directly from Claude through the skills that the plugin adds.